Planners at a rail operator simulate a new timetable through a Claude assistant. The application told Claude that the simulation had begun, got an empty response, and left it out of `messages`. Now an early conflict at one junction has turned up, with the simulation still going.

With async tools on the Claude Messages API, the trailing `user` message still holds the call's first running result, the `tool_result` with `status: "running"`. Output doesn't belong in that block, and the message can't take a second result for the same call. Two routes remain:

1. Keep waiting, and include the conflict in the call's final result.
2. Send the request again. After Claude's response, send the conflict as a late result, a further `tool_result` for the same call.

The second route delivers the finding sooner, so it suits planners who want to react before the simulation ends.